# Sequencing guide: taking an install out of an MCP tunnel and putting it back

A Claude Enterprise MCP tunnel holds at most two certificate authorities (CAs), and a replacement needs one free place. Every unrevoked entry under **Certificates** counts, expired or not. When both places are full, three cases are tested in order and the first match decides:

1. A replacement is partway done and setup didn't stop at the limit. Continue it with the recorded old fingerprint, and free nothing.
2. Two clusters or two first hosts each use one of the CAs. Remove one install.
3. Anything else. Revoke an unused certificate.

The rest of this guide covers case 2.

**Which install goes?** The one whose CA has expired or will expire first.

**In what order?** Any hosts that you added to that install are removed before the install itself.

**When does it return?** That depends on the CA of the install that stayed. If that CA needs no replacement, add the removed install again and stop, because no further procedure is needed. If it does need replacing, wait until the procedure's last step is finished. Adding the install earlier brings a new CA, which would occupy the place that the procedure needs.

**How does it return?** Add the cluster, or add each host. A revoked CA is never reused for this.

**What if the hosts have no first host left?** Get new tokens first. Then set up a Docker Compose host with the same tunnel and the same routes, and skip **Create a tunnel and its tokens** in those setup steps.